Learn with Coursera, a plugin in the Claude plugin marketplace, opens with a diagnosis step made up of three quick questions. It asks about the user's topic and how that topic applies to their role. It asks for their familiarity level, on a range that runs from "brand new" to "solid, want more". It also asks which learning format they prefer. The search of Coursera's catalog comes after these questions.